A Windows user who saves a Claude API key for the `ant` CLI and sees no effect in the same window needs to open a new terminal, because the PowerShell command `setx ANTHROPIC_API_KEY "sk-ant-api03-..."` takes effect only there. With zsh, the key is kept by adding an export to the shell's startup file and reloading it:

```bash
echo 'export ANTHROPIC_API_KEY=sk-ant-api03-...' >> ~/.zshrc
source ~/.zshrc
```

Bash follows the identical pattern with `~/.bashrc` as the file. All three methods persist the variable `ANTHROPIC_API_KEY`.